**Q: Fax.Plus for Claude still needs a physical fax machine somewhere, and it's a single-country service, correct?**

No on both points, going by the plugin's Claude marketplace listing. Fax.Plus is cloud-based, and the listing says that it "handles compliant document transmission without a fax machine." On reach, the listing describes Fax.Plus as trusted by teams in 180+ countries, and it names three kinds of teams: healthcare, legal and financial. The 180+ figure and the word "compliant" are the listing's own claims about the product. The listing does not name the countries or any particular regulations or standards.